Historical cases are the fallback for agent evals in the playbook of Anthropic's forward deployed engineering (FDE) team when read access to live data is not available early. Subject matter experts annotate the reasoning behind each past outcome, which gets the build moving. The playbook warns that this route usually creates more work in production shadow mode, the stage where the agent runs on live cases without its outputs being acted on. The cause is that historical records lean toward common paths and rarely include the reasoning.